**The `confirm` option when constructing a TypeScript desktop driver**

`confirm` is an approval callback you pass to a subclass of `BetaAbstractComputerToolset20260801` (beta, Anthropic TypeScript SDK). A driver implementing `type` and `key` requires it unless `configs` turns those tools off. This one uses your own `askUser()` function to ask a person before every call.

```typescript
const client = new Anthropic();
const desktop = new MyDesktop(display, {
  confirm: (ctx) => askUser(`Allow the "${ctx.member}" tool?`)
});
try {
  const runner = client.beta.messages.toolRunner({
    model: "claude-opus-5-6",
    max_tokens: 1024,
    tools: [desktop],
    messages: [{ role: "user", content: "Open the calculator and compute 17 * 23." }]
  });
  for await (const message of runner) console.log(message);
} finally {
  await desktop.close();
}
```

`MyDesktop` is your subclass. Read the computer toolset's safety steps before using anything but a throwaway machine.